**Where does the MCP tunnel proxy get its config from?**

*I deployed the proxy for MCP tunnels on Claude Platform and want to change a setting. Which file is it actually reading?*

That depends on how you deployed it. With Compose, the MCP tunnel proxy loads `/etc/mcp-gateway/config.yaml`, so that is the file to edit.

With Helm, the proxy reads the rendered ConfigMap instead. That ConfigMap is filled in from the values under `gateway.config.*`, so those values are where your settings belong. The configuration fields, such as `listen_addr`, `log_level` and `routes`, are the same set for both deployment styles. MCP tunnels on Claude Platform are in research preview.